**Four ideas from Rakuten's Yusuke Kaji, defined**

Yusuke Kaji, General Manager of AI for Business at Rakuten, returned to four ideas when he discussed Rakuten's use of Claude Managed Agents with Anthropic.

**"Galileo."** This is Kaji's name for a power user who contributes across domains far beyond a single specialty or discipline. He applied it to product manager Shoko Sakamoto. On her own, she used agents to build FinOps (cloud financial operations) pipelines over multiple public clouds, including dashboards and customized stakeholder views, and she set up ambient agents with observability skills that alerted her to anomalies in her products.

**Leading a team of agents.** Kaji compared colleagues who managed agents to strong leaders guiding a team. One regularly ran multiple agents in parallel, one on market research and another on data analysis, while checking overnight outputs from long-running agents. That colleague gave concrete real-time feedback and brought the results together in a final deck.

**Information density.** Written communication, Kaji said, tends to be sparse in information. Rakuten therefore supported mobile natively, so employees could use voice to capture more detail about a problem and assign tasks on the go. Pointing to Rakuten Mobile, he said the company had democratized the telecom industry and could use that network to democratize innovation with AI agents.

**Organizational learning.** Knowledge inside a company is scattered among people, documents and systems. Kaji argued that agent memory at scale makes any one agent's insight available to the whole system, so that individual learning instantly becomes organizational learning and tasks needing the organization's full breadth of knowledge become possible.